A graduate student optimised his binder designs against one structure predictor and suspects the high scores only reflect that optimisation. Check A1 of Anthropic's binder-gauntlet skill tells Claude to re-predict each binder–target complex from sequence with at least one predictor not used in design or scoring, and two if available. Examples include AF2-multimer, Boltz, Chai and Protenix/AF3-class tools, each run with several seeds. A check adds evidence only if the design loop did not optimise against it.

Claude records interface confidence (ipTM, interface pAE, ipSAE) and agreement with the designed pose (DockQ, interface RMSD, binder RMSD after target superposition). A confident prediction in a different pose is a failure.

With only one independent predictor, Claude runs more seeds and labels section 1 of the validation dossier "single-predictor". With none, it says so and reports checks A2, A3, A5 and A9 with the design-time predictor, marked not independent.